**My Playwright driver works in a disposable browser. What has to happen before I point it at real work?**

For the browser toolset (beta, in Anthropic's Python and TypeScript SDKs), six steps come before you run a driver against anything but a throwaway browser:

1. Write a URL policy that refuses each `navigate` URL the task doesn't need.
2. Intercept requests in your driver, and test every request against those same rules.
3. Apply egress policy to the container, so that the network blocks what the driver can't see.
4. Confine uploads and downloads, or leave uploads off.
5. Gate consequential members (the toolset's actions) with `confirm`, an approval callback.
6. Give each session a dedicated container or VM as an isolated browser host.

The browser use tool's general security precautions apply as well.